The timing of mTLS (mutual TLS) rotation in Claude Code follows failed requests and settings, because Claude Code doesn't watch the certificate and key files for changes. At the moment you replace the files, nothing happens. The new pair is presented on the retry after a qualifying connection failure, such as a reset or TLS handshake error, or on the next request after Claude Code applies settings, whichever comes first. Replace the files before the current pair expires, so the next startup doesn't load an already-expired pair.